The `Authorization` and `anthropic-version` headers are the two headers in the example request for the Claude API's List Effective Spend Limits endpoint, `GET /v1/organizations/spend_limits/effective` (Claude Enterprise organizations only, not Claude Console). `Authorization` carries the key as `Bearer $ANTHROPIC_API_KEY`, and `anthropic-version` is set to `2026-10-21`.

```bash
curl https://api.anthropic.com/v1/organizations/spend_limits/effective \
    -H 'anthropic-version: 2026-10-21' \
    -H "Authorization: Bearer $ANTHROPIC_API_KEY"
```